**Decision guide: keeping users informed during long Claude agent turns**

A Claude agent working through a long chain of tool calls may say nothing for a while. Two approaches address this: a reminder sent on demand as a turn-scoped system message (a `system` message with `"clear_at": "next_user_message"`, in force only until the next user message), or a standing request in the system prompt.

**Is your model supported?** The on-demand reminder pattern, which uses the beta header `thinking-display-updates-2026-08-18`, covers these models:

- claude-fable-5-2, claude-fable-5-1 and claude-fable-5
- claude-mythos-5-2 and claude-mythos-5-1
- claude-opus-5-6 and claude-opus-5-5
- claude-sonnet-5-6 and claude-sonnet-5-5

**Is your platform supported?** The pattern has beta status on the Claude API, Amazon Bedrock, Amazon Bedrock (bedrock-runtime), Claude Platform on AWS and Microsoft Foundry. It is also in beta on Claude Models on Google Cloud, in the Anthropic managed and Google managed forms alike. Requests through bedrock-runtime carry the beta inside the request body, in the `anthropic_beta` array.

**What about data retention?** The pattern is eligible for zero data retention (ZDR). Restrictions apply to Covered Models.

**If turn-scoped messages are available,** count the steps that show the user nothing and send a reminder after several of them. Timing the request this way means Claude is prompted only when someone has been waiting. In Anthropic's tests with Claude Opus 5.5, this roughly halved the proportion of coding tasks with a long silent stretch, and cost showed no measurable difference.

**If they are not available,** write the request into the system prompt and ask Claude to give regular updates as it works.